The chief of staff at a manufacturing company is an Owner of its Claude Enterprise organization, but he is no spreadsheet expert. He wants one picture and a couple of sentences on the company's Claude spending for a slide, and he usually waits for an analyst to build them.

Analytics chat lets him ask directly. It is part of Analytics in a Claude Enterprise account, and it takes a question in plain language about the organization's analytics, then returns a chart and a short summary. He could type something like "How much are we spending on Claude?" and get both pieces back. The answers draw on the same analytics available elsewhere in Analytics, where the dashboard shows the organization's usage and spend. His Owner role, like the Primary Owner role, can access all analytics on usage-based billing.